Lawyers in a multi-client practice need a way to open a workspace for a new engagement, see which workspaces exist, move from one to another, archive a finished one, or work with no matter active at all. Anthropic's anthropics/claude-for-legal repository on GitHub covers those five tasks in its Litigation Counsel plugin (folder name litigation-legal), through a skill called `matter-workspace`.